Chen is product counsel at a software company, and she learns about upcoming releases from the engineers' ticket boards. She wants her legal review tool to see the same boards that the product teams use.

The `product-legal` plugin in Anthropic's Claude for Legal repository, which handles launch review against house risk calibration and marketing claims checks, ships three connectors for this. A connector is an MCP server that wires Claude to a team's data. Linear and Atlassian (Jira) each give Claude a launch tracker and issue tracking. Asana gives it a launch tracker and project tracking.

Each of the three connects to the customer's workspace. If Chen's engineers file issues in Jira while the marketing team plans launches in Asana, both have a matching connector in `product-legal`. A plugin's connectors are defined in its `.mcp.json` file.